**My understanding is that Anthropic's xlsx skill wants live formulas in the cells even when Python could just calculate the total. Have I got that right?**

Yes. One of the requirements that the xlsx skill in anthropics/skills sets for every output is "Use formulas, never hardcoded results." Its example writes the formula into the cell with openpyxl:

```python
sheet['B10'] = '=SUM(B2:B9)'
```

The skill tells Claude to do this instead of adding the numbers in Python and placing the finished total in B10. The stated reason is that the sheet must recalculate when its inputs change. A formula in B10 follows any later edit to B2 through B9, while a number computed in Python stays fixed.